**Q: I'm new to bank operations. Can someone give me a concrete picture of how manual work actually loses money?**

Anthropic's financial services guide to building autonomous AI agents uses a commercial loan application as its example. It asks the reader to recall the most recent one and count how many systems it touched and how many people moved data between them by hand. Every such handoff, the guide says, adds hours, brings in errors, and frustrates both the team and the customer. Repeated over thousands of transactions, the result in the guide's words is "millions in preventable costs". It names a human cost as well: employees burn out on this work when they could be doing something more valuable.